**Checking that a background eval really finished**

A notification that the background eval command has exited does not by itself show that every case was run. For that reason, the `/claude-api hillclimb` workflow for Claude-powered apps verifies the outcome on disk before reporting a score. Two conditions have to hold in the round's `vN` directory. The number of result rows must equal N×R, the case count multiplied by the repetition count, in `vN/results.jsonl`. In addition, `vN/summary.json` must be present.